**I scan responses for a `tool_use` block named "advisor" and never find one. What am I missing?**

The block type. In the Claude Messages API, the advisor tool (beta) runs server-side, so an executor model's call to the advisor model shows up as `server_tool_use`, with `name` equal to `"advisor"`. Match on both fields. In Python:

```python
advisor_called = False  # set once, before the loop

# after each response inside the loop
advisor_called = advisor_called or any(
    block.type == "server_tool_use" and block.name == "advisor"
    for block in response.content
)
```

The `or` keeps the flag true once any turn has included a call, even if later responses contain none. Use that flag to decide whether the executor needs a reminder to consult the advisor.